# Evaluation plan: a same-model control arm for advisor tool experiments

**Goal.** Measure what a stronger advisor contributes to a research agent built on the Claude API's advisor tool (beta, header `advisor-tool-2026-03-01`). With this tool, the executor model performs the task and consults an advisor model for guidance partway through.

**Control arm.** Each executor is first advised by its own model. A request names the executor in the top-level `model` field and the advisor in the `model` field of the tool definition, so the control repeats one ID. The relevant fields for Claude Sonnet 5.6 are:

```json
{
  "model": "claude-sonnet-5-6",
  "tools": [
    {
      "type": "advisor_20260301",
      "name": "advisor",
      "model": "claude-sonnet-5-6"
    }
  ]
}
```

The compatibility lists permit this for every executor but one. Claude Opus 4.6 advised by `claude-opus-4-6` is valid in the same way.

**Exception.** Claude Haiku 4.5 runs as an executor, yet no executor lists it as an advisor, itself included. An unsupported pair fails with a `400 invalid_request_error` naming the two models, so the Haiku 4.5 row has no same-model control. Claude Haiku 5.5 (`claude-haiku-5-5`) does advise some executors, Haiku 4.5 among them, and serves as the substitute in that row.

**Swap arm.** Some executors accept identical advisor sets, and the members of each group can advise one another in both directions:

- Opus 4.8 and Opus 4.7 share 13 advisors.
- Haiku 5.5 and Sonnet 5 share 15 advisors.
- Opus 5.6, Opus 5.5, Opus 5, Fable 5 and Mythos 5 share 9 advisors.

**Precondition.** Covered Models such as Opus 5.6 require 30-day data retention, also as advisors, unless the organization qualifies for zero data retention with them. A request fails if the organization or workspace does not meet that requirement.